**I assumed my CI job could run the Claude Code end-to-end test from any machine while the runner lives in our cluster. Is that right?**

Not with the local-file recipe. For Claude Code self-hosted environments (public beta on Team and Enterprise plans), that recipe expects an environment and a runner to be set up already, and it expects your CI job to start the runner process on the same host as the test script.

The reason is the read-back path. A Stop hook, which Claude Code runs when Claude finishes a turn, is installed on the runner and writes each turn's final reply to a local file. The script reads the reply from that file. Runners on separate infrastructure are a different case, handled as remote test runners.